A marketing-copy platform has tracked each agency client in its Claude organization for months. One agency now wants to pay for usage itself, and the developer fears having to start a fresh record, update stored IDs and lose the history.

The record in question is a user profile, which lives in the developer's own Claude organization and stands for one customer. Linked billing, in beta on the Claude API, can link a profile that already exists, provided it isn't archived. Linking leaves the profile's ID and its usage history as they were, so the stored ID stays valid. A customer with no profile yet gets one created once, here with the Python SDK:

```python
client = anthropic.Anthropic()

profile = client.user_profiles.create(
    name="Example Customer Inc.",
    external_user_details={"reference_id": "cust_2abc3def"},
)

print(profile.id)
```